**Removing an allowed domain entry that overrides a Claude Tag connection**

An allowed domain entry attaches no credential, so when Claude Tag uses one in place of a federated connection, Claude's requests arrive with no token. Fix this by removing the entry, or by changing it so that it no longer covers the connection's hosts. The federated connection allows the requests it covers on its own, without any domain entry for those hosts.